**Confirming the prefix check runs before measuring breaks**

A measurement showing zero broken conversations means nothing if the Claude API never checked them. On preserved-thinking models such as Claude Opus 5.5 and Claude Fable 5.2, a prefix break occurs when history before a thinking block differs from what the block's signature recorded. Before counting such breaks, a developer sends a conversation that is broken on purpose and verifies that the API reports it. The Python probe script automates this step when given the `--self-test` flag:

```text
python3 shared/preserved-thinking-migration/drop_block_probe.py --self-test --model claude-fable-5-2 --yes
```